To unit-test a "waiting on you" badge in a firmware team's review tool, a developer wants a realistic sample of what arrives when a helper agent is stuck until someone responds.

Claude Managed Agents (beta) signals this on the primary thread, the session-level event stream, with a `session.thread_status_idle` event:

```json
{
  "type": "session.thread_status_idle",
  "id": "sevt_01ABC...",
  "session_thread_id": "sthr_01DEF...",
  "agent_name": "code-reviewer",
  "stop_reason": {
    "type": "requires_action",
    "event_ids": ["sevt_01XYZ..."]
  }
}
```

The top-level `id` belongs to this status event itself. `session_thread_id` names the blocked subagent's thread, and `agent_name` supplies a label for the badge. Inside `stop_reason`, a `type` of `requires_action` means the subagent needs your client, and `event_ids` lists the IDs of the pending events. The badge should check `stop_reason.type`, because the idle event uses `stop_reason` to say why the agent stopped.